**Short names are better, I always thought. So `files` or `helper` should be ideal for an Agent Skill?**

Both are valid characters-wise, but Anthropic's Skill authoring guidance advises against them, for two related reasons. `helper`, like `utils` and `tools`, is a vague name. `files`, like `documents` and `data`, is an overly generic one.

A Skill's name should let someone understand what the Skill does. Name the activity and its object instead: `processing-pdfs` or `analyzing-spreadsheets` says far more than `documents` or `data`, and `testing-code` says more than `tools`. The `name` field allows up to 64 characters, made of lowercase letters, numbers and hyphens, which leaves room for a specific name.